**Q: I assumed I'd need my own revision counter in `metadata` to track edits to a Claude Managed Agents agent. Is that really necessary?**

The platform already counts for you. Agents in Claude Managed Agents (beta) are versioned, and the create response includes a `version` field. A newly created agent has `"version": 1`. From then on the number increments each time an update changes the agent. The increment is tied to an update that changes something, so an agent at version 3 has been changed twice since creation. Per-session overrides of fields like `system` or `tools` don't change the agent. You can keep `metadata` for other key-value tracking.